Lower latency is the reason to run a batch of Claude's tool calls at the same time, and doing so is usually safe when the operations only read data and don't depend on each other. Side effects, shared state and ordering requirements point the other way: such tools might be better executed one at a time. Sorting tools along these lines is how a developer picks an execution strategy for parallel tool use in the Claude API.